When a Model Context Protocol (MCP) client launches the server itself as a child process and then exchanges JSON-RPC traffic through that child's standard streams, the connection has two directions. Messages bound for the server arrive on the server's `stdin`, and messages bound for the client leave on the server's `stdout`. MCP specification version 2026-07-28 calls this arrangement the stdio transport.